**Q: I'm building a dashboard on Claude's Compliance API and only match `artifact_publishing_enabled` for Artifact settings. Is that all of it, or will I miss external sharing changes?**

You will miss them, because publishing, external sharing and presence are recorded under separate update types. In the `updates` array of a `ClaudeOrganizationSettingsUpdated` activity, match these three:

- `artifact_publishing_enabled` records a change to the Artifact publishing setting.
- `artifact_external_sharing_enabled` records a change to the Artifact external sharing setting.
- `artifact_presence_enabled` records a change to the Artifact presence setting.

```json
{
  "type": "artifact_external_sharing_enabled",
  "previous_value": true,
  "current_value": false
}
```

All three describe organization-level changes and have the same shape, with optional `current_value` and `previous_value` fields that are boolean or null. One handler can therefore process them, keyed on `type`.